A night shift supervisor is told that most of last month's rejects came from his crew, and he wants to know whether the count is fair. The root-cause-capa skill in Anthropic's Claude for Manufacturing plugin requires Claude to state the base rate, meaning each group's share of the parts run, alongside any failure cluster. Its example: "Eleven of fourteen failures on night shift means nothing if night shift ran eighty percent of the parts." The skill calls this the single most common way a clustering claim turns out to be nothing, and notes that computing it takes one extra division. It also requires small numbers to be reported as small numbers. Three failures split two-to-one across shifts is not a pattern, and the skill says stating that plainly is more useful than dressing it up.